Ravi has spent a week on a keyword table for his operations agent: if the message contains "invoice", inject the billing playbook, and so on. The table keeps growing, and users keep phrasing requests in ways it misses.

In Agent Skills, delivering a skill's full instructions into the conversation context is called activation. It is tier 2 of progressive disclosure, the staged loading of skill content, and it happens when the model or the user selects a skill. Most implementations rely on the model's own judgment here instead of trigger matching or keyword detection in the harness, the program around the model. The model reads the catalog of skill names and descriptions, decides that a skill is relevant to the current task, and loads it. Ravi can drop the table, show the model the catalog, and give it a file-read tool or a dedicated activation tool.